Reusing the tested model as the grader may look convenient in a Claude API eval, but it should be avoided. A grader from the same family as a tested model tends to prefer responses that resemble what it would produce itself. Where variants finish nearly level, consider handing the verdict to a different family or to a small jury of judges. The LLM-judge bias behind this advice is self-preference.